After trying an unattended morning summary on sample data, a backend developer at a retailer wants it to report on the company's real listings. She is looking for the one place in the code where the sample store gets wired in.

In the scheduled-digest script `run_morning_digest.py`, part of Anthropic's commerce-agents repository, that place is the function `build_demo_agent`. As shipped, the script runs a single `MerchantAgent` turn over the retail example's mock merchant. `build_demo_agent` is the function to replace with a `MerchantAgent` over your own `MerchantBackend`, where the `MerchantBackend` stands for the merchant's back-office systems.

The developer therefore opens `merchant-agent/managed-agents/scheduled-digest/run_morning_digest.py` and replaces `build_demo_agent` so that the script gets a `MerchantAgent` built on her company's `MerchantBackend`. The digest turn then asks what needs attention today over her company's systems.